**Q: If I `/fork` in Claude Code and both sessions edit code, won't they be changing the same files?**

Usually the copy is steered away from that. `/fork` copies your conversation into a new background session, and Claude Code instructs that copy to create its own worktree before it makes code changes. Two limits apply. The instruction isn't given when the copy edits in place, so in that case don't expect a separate worktree. It also requires Claude Code v2.1.221 or later, so check your version before relying on the isolation.